IDC Quanta is a plugin in the Claude marketplace, listed at claude.com/marketplace/plugins/idc-quanta. It brings two kinds of work into Claude: IDC market intelligence and technology sourcing, the second meaning help with choosing a technology. According to its listing, the plugin is grounded in live IDC data and comes with cited sources. Using it requires an IDC subscription.